An IT administrator at a design studio maintains an inventory of the software that staff use. A colleague has added something that lets Claude read and write files on her workstation, and the administrator needs two entries for his spreadsheet: the underlying package and its version.

What the colleague added is Filesystem, an extension in the Claude plugin marketplace that allows Claude to interact with the local filesystem. Its listing, at claude.com/marketplace/plugins/filesystem, gives both details in one sentence: "Underneath the hood, it uses @modelcontextprotocol/server-filesystem v2026.7.4."

The extension's display name and the package name are different, so his inventory row records them separately. The name shown in the marketplace is Filesystem, the package that it runs on is @modelcontextprotocol/server-filesystem, and the version stated on the listing is v2026.7.4.